**Is `message-threads-2026-08-12` an API version I'm supposed to pin?**

*Reviewing a pull request that adds this dated string to our Claude requests. It looks like a version number to me.*

That string is a beta header. On Claude Platform, beta headers give access to experimental features and new model capabilities before they become part of the standard API. This one is the required header for message threads, a beta feature of the Messages API that keeps a conversation on the server for a short time so that later requests send only the new messages. In the pull request, look for a `thread` parameter in the body of the `/v1/messages` calls, because a thread request needs both the header and that parameter. Another example of a beta header is `compact-2026-09-04`, which belongs to compaction on demand.